# Design note: four controls over accounts on verified domains

Claude's centralized management (beta, Enterprise plans) lets parent owners and admins govern the company's verified email domains from admin.claude.com. Four controls touch accounts on those domains, and each one solves a different problem.

**How people sign in.** Require SSO for Claude and Require SSO for Console force single sign-on for a domain's users. Each is set per domain, from the Domains page or from an identity provider's Domains section.

**What people can create.** Restrict organization creation sits under Security on the Organizations page. When it's on, nobody on a verified domain can create a new organization, and that includes a personal account. The Security page in the side menu is where each organization's HIPAA status is listed.

**What outside accounts can connect.** Restrict verified-domain connectors to your enterprise is on the Domains page. It stops a Claude account outside the enterprise from using an email on your domains to connect supported connectors such as Google Drive, Gmail, Microsoft 365, and Slack.

**What happens to existing personal accounts.** A domain claim handles these. Parent owners and admins start it from the parent console, no longer from a child organization's settings, and pick one child organization (an individual Claude organization under the parent) as the destination. The claim covers every Free, Pro, Max, and Ultra account on the domains verified at that point. Each person picks Bring what you can or Start fresh, and the personal account closes in both cases. Not everything can move, and a person needs a seat in the destination organization to bring their data.